**Q: If I put a business question to SuperMe through Claude, I'd get views from several experienced people and could compare them, right? Not just one answer?**

Yes, that matches how the SuperMe listing in the Claude marketplace describes it. With the SuperMe connector added to Claude, you ask a business question, and SuperMe finds the people with the most experience on that problem. According to the listing, you then get instant perspectives grounded in those people's work and can compare their answers. From there you can go deeper, either with the whole group or with individual profiles, so a follow-up can be aimed at everyone who came up or at one person whose view interested you.